Deleting a Claude Code agent proxy profile has effects beyond the profile itself. Everything the profile was bound to loses its policy, and the credentials attached to the profile are deleted along with it. In the Compliance API feed at GET `/v1/compliance/activities`, those credentials produce separate `ccr_agent_proxy_credential_deleted` activities, one each, up to a cap of 100 for a single profile deletion. The removal of the profile is recorded as `ccr_agent_proxy_profile_deleted`.